A coding help desk receives two very different kinds of message. Some users ask a one-line question, such as what a command-line flag means. Others paste a bug that appears only under load. The developer has started writing a keyword classifier to decide which messages deserve careful reasoning.

Adaptive thinking on Claude Platform already makes that distinction. Thinking is the work Claude does on a problem before it answers, and with adaptive thinking the amount fits the request. Claude thinks little or not at all about a one-fact question, and it thinks at length about a tricky bug. One setting serves both kinds of message in the Messages API, shown with the Python SDK:

```python
response = client.messages.create(
    model="claude-opus-5-6",
    max_tokens=16000,
    thinking={"type": "adaptive"},
    messages=[{"role": "user", "content": prompt}],
)
```